**Q: There's a broad pending proposal in my OpenShell sandbox that I never wrote. If I submit a tighter one, I can leave the old one alone, correct?**

Correct. When an NVIDIA OpenShell sandbox observes a denial it cannot scope to L7 (the application layer), it auto-drafts a broad L4 proposal so the operator has something concrete to look at. The policy advisor guide (v0.1.2) calls these "mechanistic" drafts. Submit a refined L7 proposal for the same `(host, port, binary)` and the gateway automatically rejects the draft with the reason "superseded by chunk X". The new submission wins by structural overlap, so no extra cleanup is needed and neither is a `supersedes_chunk_id`.